Reading live crypto market data from Claude is the job of six tools in one marketplace plugin. Tickers come from `revx_get_tickers`, candles from `revx_get_candles` and order-book depth from `revx_get_order_book`. The other three are `revx_get_all_trades`, `revx_get_currencies` and `revx_get_pairs`. The plugin that provides this set is Revolut X, listed in the Claude marketplace on claude.com.